**I've got one agent in Python built on LangGraph, and a colleague writes hers in TypeScript. I'm assuming the MLflow Skills plugin can add tracing in both languages. Is that correct?**

Yes. The MLflow Skills plugin for Claude Code offers automatic tracing instrumentation for both Python and TypeScript. It works across popular frameworks, and its marketplace listing names LangGraph, LangChain, OpenAI and CrewAI, followed by "and more", so those four are examples rather than the complete set. Your LangGraph agent is on the named list. To start, you can ask Claude something like "instrument my agent with MLflow tracing". The plugin requires MLflow 3.8+.